**Q: Is it fine to leave effort unset in my Claude API requests? I figured the default is the same across models anyway.**

The request works without it, but defaults are not uniform: the default effort level differs from one Claude model to another. Setting `output_config.effort` explicitly is a recommended practice for that reason, and also because the best starting level depends on both your model and your workload. Claude Sonnet 4.6, for example, defaults to `high`, while `medium` is the recommended level for most applications on it. With the Python SDK:

```python
import anthropic

client = anthropic.Anthropic()

response = client.messages.create(
    model="claude-sonnet-4-6",
    max_tokens=4096,
    messages=[{"role": "user", "content": "Write a function that merges two sorted lists"}],
    output_config={"effort": "medium"},
)
```